A fifth-year associate at a large firm is considering a move into technology and asks what a former practicing lawyer would do at an AI company. At Harvey, the legal AI company that offers Claude on its platform, such lawyers work inside the product teams. Niko Grupen, Harvey's Head of Applied AI, explained in Anthropic's case study: "Our secret sauce is this environment where we have domain experts embedded into teams and processes." He described legal researchers who are former Big Law attorneys sitting alongside AI researchers and engineers. In his words, "They whiteboard together from concept, mapping legal problems to model problems." The lawyers are thus involved from the first idea onward, and the case study says this deep domain expertise drives Harvey's rigorous approach to model selection.